**Q: I'm new to the computer toolset in Claude's beta Messages API. I assumed a left click always needs an x and y position. Is that right?**

That assumption is mistaken. The `left_click` action clicks the left mouse button at the specified (x, y) pixel coordinate when one is given. If `coordinate` is omitted, the click happens at the current cursor position.

The action appears as a `BetaComputerLeftClickToolUseBlock`, a block with `type: "tool_use"`, `name: "left_click"` and `toolset_name: "computer"`. Its `input` has the type `BetaComputerLeftClickInput`. An input without `coordinate` is therefore a valid request, and it means a left click wherever the cursor already is.